To fill a comparison screen for a bike-shop chain's internal assistant, a developer began sketching a loop that would fetch Claude models one batch at a time and read each batch out of a `.data` field.

That plumbing isn't needed. `client.models.list()` in the Models API returns a page object, and iterating over that object auto-paginates, meaning the SDK moves on to further pages by itself as the loop runs. This holds for both the Python SDK and the TypeScript SDK. In Python, loop over the returned object directly and do not use `.data`:

```python
rows = []
for m in client.models.list():
    rows.append((m.id, m.display_name, m.max_tokens))
```

The chain's TypeScript front end can call the identically named method and get the same automatic paging when it iterates.